**There are three of us in the business. Do we need an Enterprise plan for Claude for Small Business, and how do we actually start?**

Enterprise isn't required. Claude for Small Business is available on every paid Claude plan, and Anthropic recommends the Team plan for businesses with more than one person, which fits a three-person business. Getting started takes three steps: install Claude for Small Business, say "set me up," and connect a tool or two, such as Intuit QuickBooks, HubSpot, or Shopify. For a fuller walkthrough, Claude Academy has a step-by-step install guide along with a list of the workflows.